Halfway through a grant application due at midnight, Tomás sees a message in Claude about nearing his limit. It stays on the screen, he assumes he has been locked out, and he closes the laptop to wait for the reset. He is on Claude Max, and last week he paid for a balance meant for exactly this situation.

Tomás could have kept typing. On Pro, Max and Ultra plans, the approaching-limit notice can linger at the very moment usage switches over to usage credits, the pay-as-you-go balance billed at standard API rates. The lingering notice makes it look like a cutoff when none has happened. Two conditions matter: usage credits must be turned on under Settings > Usage, and funds must be available. When both are met, the next request he sends is handled on credits.